Searching for something to paste over `YOUR_CLIENT_ASSERTION_JWT`, a developer of a theater rehearsal-notes app assumes that Anthropic hands out the value.

It comes from the developer's own identity provider. In Linked billing (Claude Platform OAuth, a Beta Service), requests to `auth.claude.com` carry a client assertion, which is a JWT issued for the OAuth app's **Expected audience**. The samples accept it in one of two ways: substituted for the `YOUR_CLIENT_ASSERTION_JWT` placeholder, or stored in the file that `CLIENT_ASSERTION_FILE` names. The JWT in that file rotates, so samples that use the file read it again for each request. The app's back end should do likewise. The assertion usually needs a different audience from the federation JWT in `ANTHROPIC_IDENTITY_TOKEN_FILE`, so it gets a file of its own.